`input_examples` reach the model through the prompt: the Claude API places them alongside the tool's schema, so Claude reads the sample inputs together with the definition they illustrate. Each sample is a concrete pattern for a well-formed tool call. From these patterns Claude can see when an optional parameter should be included, which formats the values take, and how a complex input is structured. The field is optional on a tool definition and works on user-defined tools and some Anthropic-schema client tools.